**`headersHelper` for Claude Code plugin marketplaces**

`headersHelper`, set on a url plugin marketplace or on a catalog entry, runs a command that mints HTTP headers, such as a short-lived token, for catalog fetches and same-origin archive fetches. Claude Code 2.1.238 (August 20, 2026) brought it to plugin marketplaces. On a catalog entry, the helper runs only when you install or update that plugin, and only after its command has been shown. `claude plugin install` and `claude plugin update` ask `[y/N]` at that point, unless you pass `-y`.